A warehouse application in Java exposes a stock-lookup tool to Claude. The developer would like code that Claude runs to call this tool itself, for example while working through a list of products.

Programmatic tool calling on the Claude API fits: code execution becomes a permitted caller of the developer's tool. In the Java SDK the feature is non-beta, called through `client.messages()`, and its key types are `CodeExecutionTool20260120`, `Tool` and `ContentBlockParam`.

Two calls matter. On the builder of the stock-lookup `Tool`, he names code execution as an allowed caller:

```java
.addAllowedCaller(Tool.AllowedCaller.CODE_EXECUTION_20260120)
```

On the next request, he passes back the container id taken from the earlier `response`:

```java
.container(response.container().get().id())
```

The version suffix is the same in both names: `CodeExecutionTool20260120` pairs with `CODE_EXECUTION_20260120`.